"Provide clear context" is a best practice for prompts that ask Claude to fix or modify code through the Claude API's text editor tool (`str_replace_based_edit_tool`). It means saying which files to examine or which issues to address, which helps Claude find the right files and make appropriate changes. "Can you fix my code?" names neither a file nor an issue. A better version reads: "There's a syntax error in my primes.py file that prevents it from running. Can you fix it?"